Six requests to the Claude Messages API were logged for a query that yielded only four sub-questions. The two extra calls sit at the edges of the run: the first appears ahead of the line "Generated 4 sub questions.", and the last follows the fourth sub-answer, before the final response is shown. Each is a `POST` to `https://api.anthropic.com/v1/messages`. The query was "Compare the investments made by Uber and Lyft", run in Python through LlamaIndex's `SubQuestionQueryEngine`, with `claude-opus-5-5` set as the model, in a Claude Cookbook notebook named after that engine and published March 1, 2024.